`user_profile_id` and `scope` tell a Claude Platform OAuth (beta) pushed authorization request (PAR) who the customer is and what access is requested. The ID refers to a user profile that represents the customer, belongs to your own organization and is not archived. The scope has two permitted forms: `billing:attribution` alone, or `billing:attribution offline_access`, which also gives your app a refresh token.